Preparing an internal briefing on Model Context Protocol (MCP) changes, an engineering manager named Stefan gets a question from his team. If servers now pass around IDs such as `basket_id` to track state, why did the protocol not gain a formal way to label them? One engineer suspects an oversight.

The answer is scope. SEP-2567, "Sessionless MCP via Explicit State Handles" (created 2026-03-11, status Final), left a declared handle mechanism out in order to keep the proposal to the minimum needed to remove sessions. Its protocol change is the removal of sessions and the `Mcp-Session-Id` header. Handles, the server-minted IDs that carry state between calls, remain a tool-design pattern.

Stefan's briefing lists declared handles as possible follow-up work, for example shared JSON Schema `$defs` or a tool annotation, and tells the team that SEP-2567 provides neither.